**Decision guide: does Zoom's phone:master scope list the API you need?**

This guide follows the list of classic Zoom OAuth scopes kept in the partner-built Zoom plugin of Anthropic's knowledge-work-plugins repository, where each scope is paired with its associated APIs.

**Will the integration change sub accounts' data or only view it?** `phone:master` covers both. It pairs Get, List and Download operations with Add, Create, Update, Assign and Delete operations, so Get a user's profile stands next to Update a user's profile settings. For contrast, `phone:read` is described as "View your phone information" and `phone:read:admin` as "View all users' phone information".

**Does it manage phone numbers?** The scope includes Create phone numbers, Activate phone numbers, Unassign a phone number, Delete a phone number, Delete unassigned phone numbers and Get ported numbers details. Peering phone numbers can be listed, updated and removed.

**Does it send texts or retrieve faxes?** Look for Post SMS message, Get SMS by message ID and Get account's SMS sessions, plus List SMS campaigns and Assign a phone number to SMS campaign. On the fax side are Download fax file and two log APIs, Get account's fax logs and Get extension's fax logs.

**Does it block incoming callers?** An account's inbound block rules can be added, updated, listed and deleted. The scope also has Add an extension's inbound block rule, Mark a phone number as blocked for all extensions, Update a blocked list and List an account's inbound blocked statistics.

**Does it work with locations?** Emergency service locations can be added, listed and fetched. Related entries are List default emergency address users, List real time location for users, List detectable personal location users and List users permission for location sharing.